**`get_recording_resource` (Zoom MCP server)**

`get_recording_resource` fetches recording-oriented data for a Zoom meeting. Its `meetingId` parameter accepts a meeting UUID or a recording ID:

```text
get_recording_resource
  meetingId: "MEETING_UUID_OR_RECORDING_ID"
```

The zoom-mcp skill in the partner-built Zoom plugin for Claude recommends it when the user needs data such as transcript timelines, summary segments, next-step segments, playback URLs, or recording metadata.